**Q: Type mismatch in Java: I renamed my call to `addSystemMessageOfBlocks` for Claude SDK v3, but it refuses my list. What element type does it want?**

It wants `TextBlockParam`. In v3 of the Java SDK, which sends API version `2026-10-21`, a system message has its own content class, `SystemMessageParam.Content`, and `addSystemMessage` now takes that class. Its blocks are `TextBlockParam`, not the general `ContentBlockParam`, so drop the wrapper:

```java
// v2
builder.addSystemMessageOfBlockParams(List.of(ContentBlockParam.ofText(textBlock)));

// v3
builder.addSystemMessageOfBlocks(List.of(textBlock));
```

Beta code uses a different element type, `BetaSystemMessageParam.Content.SystemMessageContentBlock`. You create those with `ofText`, `ofToolAddition`, or `ofToolRemoval`. If your system message is just a `String`, `addSystemMessage` accepts it exactly as it did in v2.